**An Undo toast instead of a confirmation dialog in Cowork**

An Undo toast replaced a confirmation dialog in Cowork on 2026-09-02, so the change went through at once and could be reversed from the toast. Not every confirmation disappeared, and those that remained had Update already selected. The action affected was updating a skill, whether started from a skill proposal or from a file card, and the version that changed it was Claude Desktop v1.44121.1.